Click coordinates alone don't reveal which button lies beneath them, but someone watching the desktop can look. For that reason, a computer use program can let Claude's screenshots pass without review while routing each click and each `type` action to an operator. The routing happens in `confirm`, the approval function given to a computer toolset instance, which receives the action and its input yet has no view of the screen. The toolset is a beta class in Anthropic's Python SDK (version 1.12.0 or later) and TypeScript SDK.